Less thinking, the possibility of none on easy prompts, and lighter checking of its own answers: Claude Sonnet 5.6 behaves this way at one particular effort level. Skipping is something the model can choose to do on simpler requests, and thinking remains enabled. The reduced self-checking is the trade-off to keep in mind. In a Messages API request, the level that produces this behavior is `low`, set under `effort` in `output_config`.